**Only the MCP tunnel ID was wrong: is the stored domain still removed?**

Yes, when the server certificate of a Claude Enterprise MCP tunnel came from the setup component. A right domain with a wrong ID is handled like a wrong domain: the stored domain is deleted and setup is rerun. A valid setup token matters only if you obtained one for the correct tunnel. Should the rerun end in an error, fix that error and run the same command or sync once more. This is the path for a server certificate that setup issues, available to research preview tunnels from release 3.0.0.